**Web search through a gateway that translates to chat completions**

Converting Anthropic requests into OpenAI chat completions, or translating between API formats in a similar way, does not carry web search across by itself for Claude Desktop on third-party (3P). The translation layer must perform the search whenever the model asks for one, then return `server_tool_use` and `web_search_tool_result` blocks in its response. Ask your account team for a reference implementation. The extra work is needed because the tool involved, `web_search_20250305`, is an Anthropic server tool with no counterpart in chat completions.